**Why one Files API call needs an explicit beta header**

Developers who read TypeScript code for Claude Managed Agents (beta) often notice that a single file call carries a `betas` argument while its neighbors do not. The reason lies in `scope_id`, the parameter that narrows a Files API listing to one session. Filtering with it requires the `managed-agents-2026-04-01` header, and `client.beta.files` does not attach that header on its own, so the caller supplies it.

```ts
for await (const f of client.beta.files.list({
  scope_id: session.id,
  betas: ["managed-agents-2026-04-01"],
})) {
  if (!f.downloadable) continue;
  console.log(f.filename, f.size_bytes);
  const resp = await client.beta.files.download(f.id);
  const text = await resp.text();
}
```

The loop runs after the agent's turn completes. Every entry exposes `id`, `filename`, `size_bytes` and `downloadable`. The last of these matters because the scoped list includes the input files that were mounted into the session, and the `continue` passes over entries that cannot be downloaded.

The download line has no `betas` argument. Passing the header is the sole purpose of the `beta` namespace in the list call, and both upload and download work equally on `client.files`.

The same requirement appears in other clients. A raw HTTP request pairs `?scope_id=<session_id>` with `anthropic-beta: managed-agents-2026-04-01`, and the `ant` CLI expresses it as `ant beta:files list --scope-id <session_id> --beta managed-agents-2026-04-01`.

SDK users need a release that knows the parameter: `@anthropic-ai/sdk` 0.88.0 or later for TypeScript, or `anthropic` 0.92.0 or later for Python. Earlier versions have no type for `scope_id`.